**Does model choice affect agent identity for MCP servers?**

The status is the same on every model: giving an agent its own identity on an MCP server is a beta capability, whether the agent runs on Claude Opus 5.6 (`claude-opus-5-6`) or Claude Haiku 5.5 (`claude-haiku-5-5`). It is delivered through Managed Agents on the Claude API under the name workload authorization grants, with access granted by request. Requests need this beta header:

```
anthropic-beta: managed-agents-2026-04-01
```